A single cap covering an entire organization is not the only way to control spending on a Claude Enterprise plan. When an Enterprise organization wants a limit that applies to a group of members, it can set one at the group level in addition to its organization-wide limit. These are known as group spend limits, and they are offered on Enterprise plans.